**What does the terminal view of a Managed Agents session show?**

*Before I try `ant beta:sessions connect`: what will I see on screen? And what happens if the Claude Managed Agents session has already ended?*

The terminal view (ant CLI 1.32.0 or later) displays the conversation as it happens. You see messages and tool calls, and every tool call comes with how long it took and what its outcome was. A status bar tells you the session's current state: running, idle, or waiting for your approval.

For a session that is `terminated` or has been deleted, the view becomes read-only. In that case it is for reading, not for steering the agent.